**When does Managed Agents check my geography pin against what the workspace allows? Just once, at agent creation?**

It checks more often than that. In Claude Managed Agents, the pin is the `inference_geo` value inside the `model` object, and it names the geography that serves the agent's model requests. The platform validates it against the workspace's allowlist, `allowed_inference_geos`, at three stages:

1. When the agent is saved.
2. When a session is created from the agent.
3. On every turn the session serves.

Passing the check at save time therefore doesn't settle later checks. An agent saved with `{"id": "claude-opus-5-6", "inference_geo": "us"}` needs `"us"` to be allowed when each session starts and again on each turn that session serves.